The Felt MCP (Model Context Protocol) server lets Claude tap into Felt's curated library of public datasets, according to the Felt Maps plugin listing on the Claude marketplace. Felt is a platform for creating, analyzing and sharing interactive maps, and its dataset library covers four subject areas: boundaries, demographics, infrastructure and climate.